The dispatch code in a robotics lab's coding agent routes every tool call by name. After its author let slow test runs finish in the background, he needs to recognize the moment Claude has nothing left to do but pause.

With async tools on the Claude Messages API, that moment is an ordinary `tool_use` block naming the wait tool, with an empty `input`. A `text` block can come first in the same assistant message, as in this turn from `claude-opus-5-6`:

```json
{ "role": "assistant", "content": [
  { "type": "text", "text": "The tests are running." },
  { "type": "tool_use", "id": "toolu_02", "name": "wait", "input": {} }
] }
```

The tool is declared in `tools` as `{ "type": "wait_20261101", "name": "wait" }`. The dispatcher leaves this call unanswered until a result is ready.

The loop has to be hand-written: the SDK's tool runner doesn't support async tools and replies with its unknown-tool error, such as `Error: Tool 'wait' not found`. Support starts with Claude Opus 4.8.